Overriding `execute` on a beta browser toolset driver changes which members (browser operations) Claude is offered. The Anthropic Python and TypeScript SDKs then count every member as implemented, so all members that are on by default get offered, whether or not the driver can serve them. Before using such a driver, turn the unserved members off with `configs`.